Tools such as `xargs` and `head` apply directly to input that has one plain value on each line. The `ant` CLI for the Claude API is built to fit into such pipelines, and it can print a list of resources in just that shape: unquoted IDs, one on every line. Ask for it by adding `--transform id --raw-output` to a list endpoint, here the one for Claude Managed Agents agents:

```bash
ant beta:agents list --transform id --raw-output
```